The single agent loop kit is Anthropic's starter kit for moving a multi-agent system, meaning a router or orchestrator in front of specialist subagents, toward one agent loop that loads skills and tools on demand. It lives in the GitHub repository anthropics/single-agent-loop-kit and has four parts: a Claude Code skill kept in `skill/`, four scripts, a reference loop, and a runnable example. Anyone looking for the layout of the repository should open `README.md`, which has the map. The kit is a reference implementation that is not maintained and does not accept contributions.